**Q: Deploy list pulled. What's next in `incident-triage-runbook`?**

Step two of that skill, from the "Ship Your First Managed Agent" workshop in anthropics/cwc-workshops, is a timing comparison. The agent takes the timestamps of the deploys it pulled for the last 6 hours and lines them up against two metrics for the paged service, meaning the service whose alert fired: `p99_latency_ms` and `error_rate`.

It then has to state the gap between the deploy and the moment the metric moved. The runbook's own example of the wording is "deploy 14:31, p99 moves 14:33". That comparison decides the branch that follows: a deploy that lines up leads to reading its diff, and no match leads to checking whether the service is a victim of something else.